# Questions and answers: pausing, stopping and collecting a Zoom local recording on Windows

These answers describe the C++ local recording example for the Zoom Meeting SDK in the partner-built Zoom plugin, published in `anthropics/knowledge-work-plugins`. The variable `g_recordController` holds the app's `IMeetingRecordingController`.

**Can a recording be interrupted and continued?**
Yes. `PauseRecording()` pauses it and `ResumeRecording()` continues it. Both are methods of `IMeetingRecordingController` and return an `SDKError`, which the example checks against `SDKERR_SUCCESS` before printing a confirmation.

**Where does the file path come from after stopping?**
It arrives in a callback. When the call below returns `SDKERR_SUCCESS`, the app still has to wait for `onRecording2MP4Done` to learn the final path.

```cpp
SDKError err = g_recordController->StopRecording();
```

**Is a missing encoder process proof that the recording is ready?**
No. The encoder is `zTscoder.exe`, the process Zoom uses for MP4 conversion. The example's `monitorEncoder()` sets `encoderHasStarted` when it sees that process, and sets `encoderFinished` only if the encoder was seen earlier and is now gone:

```cpp
if (encoderHasStarted && !IsProcessRunning(encoderProcess)) {
    encoderFinished = true;
    uploadRecording();
}
```

The app may upload or move the file at that point.

**How does `IsProcessRunning` find the process?**
It relies on `<windows.h>` and `<tlhelp32.h>`. The helper sets `dwSize` on a `PROCESSENTRY32`, captures the process list with `CreateToolhelp32Snapshot(TH32CS_SNAPPROCESS, 0)`, and steps through it using `Process32First` and `Process32Next`. A match between `szExeFile` and the requested name returns true, and the snapshot is released with `CloseHandle`.